**`/fast` and `"fastMode": true` on Google Cloud**

`/fast` in the terminal on Google Cloud's Agent Platform was changed in Claude Code 2.1.354 (December 21, 2026) to switch to Opus 5.6 where that model can run fast. The release added fast mode for Opus 5.6 on Agent Platform (Vertex) and on Claude Models on Google Cloud (Anthropic managed).

```
"fastMode": true
```

Passed in `--settings`, this entry had been ignored by Opus 5.5 on Agent Platform. It began running Opus 5.6 fast there at double the price, in the `global`, `us` and `eu` regions, and `-p` shows no notice.